The `anthropic-beta` header is filled in by default when a Claude SDK method targets a beta API. Such a method adds that API's `anthropic-beta` value and joins it with whatever betas the caller supplied. Helpers follow the same pattern: one that needs a beta adds the value itself and does not ask the caller to add it. This is one of the rules the Claude SDKs share, as written in the CLAUDE.md file of anthropics/anthropic-sdk-typescript.